The worked example in the growth-pulse output template, from Anthropic's Small Business plugin, is a made-up July report that demonstrates the intended shape. Its headline names the problem: "Lead volume is the best it's been all year, and the funnel is losing them at the quote stage." Its actions are ranked by money, not by ease. The first one, fixing quote-stage follow-up, is valued at ~USD 10,000 and described as "the largest number on the page."